The system prompt and user messages of a Claude Managed Agents session must not contain API keys. Both are stored in the session's event history, returned by `events.list()`, and included in compaction summaries. A secret placed in either one is durably persisted and readable through the API for the life of the session. A vault `environment_variable` credential in cloud environments, or a custom tool executed on your host, supplies authenticated access instead.